Once a task you give Claude in Slack reliably produces what you want, the next step can be to have Claude run it on its own schedule. Normally work starts when someone writes a message to Claude; scheduled runs are the option for a task that already works. In Claude Tag, Claude inside a Slack workspace, this feature is called routines.